An engineering manager was sending three junior developers to an event in Tokyo. He wanted them in workshop sessions run by people from the company that makes Claude, and he asked which titles to look for.

The Code w/ Claude 2026 Tokyo agenda labelled such sessions "Workshop". Those led by Anthropic staff included four, with times in Japan Standard Time (JST). Jason Schwartz had "How we Claude Code" at 10:00–10:45, and Koki Yoshida had "Ship your first Managed Agent" at 11:00–11:45. Sam Jiang followed with "Agents that remember" at 12:00–12:45. In the afternoon, Liam Plambeck was listed for "Agent Battle: Mine the most diamonds in 45 minutes" at 15:00–15:45.

None of these four overlapped, so each developer could attend them all. The manager noted one clash: "Agents that remember" fell inside the lunch period, which ran from 11:45 to 13:30.